**Q:** Hooks and local MCP servers in Claude Code: inside the Bash sandbox or not?

**A:** They can run outside it. Bash sandboxing limits the shell commands Claude runs and the programs those commands start. Programs configured in Claude Code can run with the same access you have on your computer, even while sandboxing is on. Examples include:

* Command hooks
* Local MCP servers
* Plugin LSP servers and monitors
* Mods
* Your status line command
* Your `apiKeyHelper` script

These are examples and not a complete list. To limit tools and commands that run outside the sandbox, run Claude Code (local mode) in a container or virtual machine with a network allowlist.